# Sequence of the data pull in `/pre-meeting`

Claude for Financial Advisors, an Anthropic plugin for Claude Cowork, includes a `/pre-meeting` skill that prepares client review documents. Its instructions to Claude order the data pull like this.

**Step 1: Identity is confirmed.** The multi-system pull begins only after the household's identity is settled.

**Step 2: The announcement.** Claude says what it is about to gather and why, so the wait doesn't look like a silent hang. In the same breath it names the data sources whose tools it looked for and didn't find, and offers to connect them, because advisors don't notice a gap on their own. The offer never blocks the work. An unconnected custodian and the research platform stay out of that line. A provider the advisor has already said they don't have is not raised again, and no "connect this" language is left in the document.

**Step 3: The dispatch.** One `Agent(claude-for-financial-advisors:source-extract)` call goes out per data source, all in a single message so they run concurrently, each with `run_in_background: false` so every result returns inside the turn. The rule holds with only one or two systems connected. Pulling in parallel means a slow or missing system degrades only its own part of the prep doc. Where two systems overlap, that read waits until the advisor names the book of record, the system to rely on for the shared data.

**Step 4: Mismatches.** A subagent that meets several candidates or a mismatch returns `IDENTITY MISMATCH` and stops. Claude shows the candidates, confirms with the advisor and re-dispatches. If the advisor already confirmed those accounts, Claude asks nothing new and re-dispatches with the confirmed set, saying the titles need not match.

**Step 5: Verification.** Claude checks that the returned blocks agree on the household before assembling anything.